The hiring-screener skill in Anthropic's Small Business plugin has a fallback for when no mail connector is available. The deliverable becomes the same grouped list of candidate messages used for approval, with every message written out in full and labelled with its recipient, ready for the owner to paste and send. The skill does not treat this as a lesser outcome: "Nothing about that is degraded — the writing and the sorting were the work."